The Desktop Extension Allowlist restricts which desktop extensions users in a Claude Team or Enterprise organization can access. When it is in use, an Organization Owner adds the ToolUniverse scientific tools extension as follows:

1. Navigate to Admin settings > Connectors.
2. Click the "Desktop" tab.
3. Confirm that "Allowlist" is toggled on.
4. Click "Browse".
5. Type "ToolUniverse" in the search field.
6. Click ToolUniverse.
7. Click "Add to your team".

Team members then download the Claude Desktop App and install the extension themselves.